# How to withdraw a tool mid-conversation with the Claude Python SDK

Deleting a tool from the `tools` array of a Messages API request invalidates the prompt cache for the whole conversation, because `tools` comes first in the cached prefix. Mid-conversation tool changes take a tool away between turns and leave that prefix alone. They are in beta, on the same models that support mid-conversation system messages (`role: "system"` messages placed inside `messages`), including `claude-opus-5-6`.

1. Send a beta header: `inline-tools-2026-09-15` or `mid-conversation-tool-changes-2026-07-01`. Choose `inline-tools-2026-09-15` when your platform accepts both.
2. Declare the complete tool set in `tools` on the first request and never edit it.
3. Append a `role: "system"` message whose `content` array holds a `tool_removal` block. The opposite block, `tool_addition`, offers a tool. Either kind can appear alone or next to `text` blocks.
4. Check the position. The message has to satisfy the usual placement rules for mid-conversation system messages, and it can't come directly after a paused turn.

```python
client = anthropic.Anthropic()

response = client.beta.messages.create(
    model="claude-opus-5-6",
    max_tokens=1024,
    betas=["inline-tools-2026-09-15"],
    tools=[
        {
            "name": "get_weather",
            "description": "Get the current weather for a location.",
            "input_schema": {
                "type": "object",
                "properties": {
                    "location": {"type": "string", "description": "City name"},
                },
                "required": ["location"],
            },
        },
    ],
    messages=[
        {"role": "user", "content": "Say OK."},
        {
            "role": "system",
            "content": [
                {
                    "type": "tool_removal",
                    "tool": {"type": "tool_reference", "name": "get_weather"},
                },
            ],
        },
    ],
)
```

The removal takes effect from its position onward. Since the block names `get_weather` and `tools` is untouched, earlier turns stay byte-identical and the cache still hits.